An advisor about to walk into a client review can learn in two or three sentences how the household is positioned and what the conversation will probably hinge on. Those sentences stop short of judging whether the portfolio is suitable for the household. They appear both in the prep doc and at the start of the chat reply as one text, with no separate chat version. In the pre-meeting skill of Claude for Financial Advisors, Anthropic's plugin, this passage is the Executive Summary.